# Decision Guide: Choosing `tool_choice` When Claude Is Thinking

The `tool_choice` setting in the Claude API takes the values `auto`, `none`, `any`, and `tool`. The last two are known as forced tool use. How each value behaves depends on whether the request uses adaptive thinking or extended thinking, which is deprecated.

| Value | Adaptive thinking | Extended thinking (deprecated) |
| --- | --- | --- |
| `auto` or `none` | Works | Works |
| `any` or `tool` | Works on models that support forced tool use, with no thinking block | 400 error |

**When Claude should reason before it calls a tool,** choose `auto` and state in the prompt when the tool should be called. A weather assistant's prompt might say, "Call `get_weather` whenever the user asks about current conditions in a city." Forcing the call would remove the reasoning, since a forced response begins with the call itself.

**When an immediate call without prior reasoning is acceptable,** `any` or `tool` is an option under adaptive thinking. Check the model first, because models that don't support forced tool use reject it on every request.

**When the real goal is a predictable shape,** use strict tool use or structured outputs. These are the features for guaranteeing the shape of the tool input or of the answer.

**When the application still runs extended thinking,** only `auto` and `none` are usable. A request that combines extended thinking with `any` or `tool` fails with a 400 error.